**Checks on an MCP tool's `_meta.ui` (TypeScript Agent SDK)**

`_meta.ui` on a tool in `McpServerStatus` (Agent SDK v0.3.280 or later) reaches the application unchanged, extra members beyond `resourceUri` and `visibility` included, only when Claude Code's three checks pass:

- `resourceUri` is absent or is a string starting with `ui://`.
- `visibility` is absent or lists only `"model"` and `"app"`.
- The whole object is at most 4,096 characters serialized as JSON.

If any check fails, the application gets at most a `ui` whose only member is a `visibility` array holding the `"model"` and `"app"` entries the server listed.